Call `runner.generate_tool_call_response()` only on turns whose `stop_reason` is `"tool_use"` when a Python loop over Claude's beta tool runner should stop on tool failures. The call returns a dict shaped `{"role": "user", "content": [...]}`. Here `runner` comes from `client.beta.messages.tool_runner(...)`:

```python
for message in runner:
    tool_response = None
    if message.stop_reason == "tool_use":
        tool_response = runner.generate_tool_call_response()

    if tool_response is not None:
        for block in tool_response["content"]:
            if block.get("is_error"):
                raise RuntimeError(f"Tool failed: {json.dumps(block['content'])}")
```

Swap the `raise` for a log call and the loop carries on, with Claude handling the failure.